Deciding what an AI usage policy should cover is left to the person requesting it, and that decision comes before a word of the draft is written. The reasoning offered is that "a policy that tries to cover everything covers nothing." So Claude is told to show the candidate sections as a checklist, wait for the user's selection, and avoid choosing on the user's behalf. This step is called the scope interview, and it is part of policy-starter, a skill in the ai-governance-legal plugin that Anthropic publishes in its claude-for-legal repository on GitHub.